**The connector dialog in claude.ai wants a type and has a "Tunnel OAuth configuration" toggle. It's a tunnel, so I switch that on, right?**

In the standard steps for an MCP tunnel connector, leave **Tunnel OAuth configuration** off, and pick **Web** if the dialog asks for a type. As a Claude Enterprise Owner, go to **Organization settings > Connectors** and click **Add** or **Add connector**. Select the custom connector option, enter the connector URL, check or enter the name, choose the authentication settings, and click **Add**.

The setting is used in a specific case: the OAuth authorization server is inside your network or its source-IP allowlist blocks Anthropic, and it has a route on the tunnel but no split metadata. A separate procedure then replaces these steps.